**Q: We run `allowManagedPermissionRulesOnly`, yet a plugin someone loaded with `claude --plugin-dir ./x` still had its tools pre-approved. Bug?**

That is expected behavior. In Claude Code v2.1.284 or later, session-only plugins, such as one loaded with the `--plugin-dir` flag, are exempt from `allowManagedPermissionRulesOnly` for `allowed-tools`, the frontmatter field where a plugin's skills and commands pre-approve tools. The Claude Desktop and `anthropic-skills` cases are exceptions to that exemption. Administrators who don't want plugins loaded with this flag can block it by turning on `disableSideloadFlags` in managed settings:

```json
{
  "disableSideloadFlags": true
}
```

With that in place, `claude --plugin-dir ./x` exits with a message naming `disableSideloadFlags`.